An SDK `tool_runner` helper is the prerequisite for client-side compaction, the feature that replaces a long Claude API conversation with a summary from within the SDK. Three ways of calling the API lack it. Direct HTTP requests, such as cURL, have no equivalent of the feature. The CLI does not include a `tool_runner` helper. The Rust SDK has no tool runner. Each of the three uses server-side compaction, which runs on Anthropic's servers.